# Troubleshooting: authentication symptoms after moving to the Anthropic Java SDK v3

Java SDK v3 uses Claude API version `2026-10-21`, and each client holds one credential.

**`build()` throws an `IllegalStateException`.** Two of `apiKey`, `authToken` and `configurationProvider` are set on the same builder, and the exception names them. Remove one. This applies to the `AnthropicOkHttpClient`, `AnthropicOkHttpClientAsync` and `AnthropicBackend` builders. A `null` or an empty `Optional` never counts toward the two.

**An exported key or token no longer has any effect.** Look for a credential set on the builder:

```java
AnthropicClient client = AnthropicOkHttpClient.builder()
    .fromEnv()
    .apiKey(apiKey)
    .build();
```

Only `apiKey` is used here. Moving `fromEnv()` after it changes nothing, because with a credential set it takes none from the environment or a profile on disk. In v2, a key or token that `fromEnv()` found could be sent in addition, or in its place.

**A credential is used although no variable is exported.** Inspect the JVM's `anthropic.apiKey` and `anthropic.authToken` system properties, which `fromEnv()` treats as part of the environment.

**A blank variable behaves differently.** In v2, `fromEnv()` used the empty value as the key or token. In v3 an empty key or token counts as unset, whether it sits in a variable or a system property.

**A gateway needs its token while the API needs the key.** Set both headers by hand:

```java
AnthropicClient client = AnthropicOkHttpClient.builder()
    .putHeader("Authorization", "Bearer " + gatewayToken)
    .putHeader("X-Api-Key", apiKey)
    .build();
```

The gateway has to strip its `Authorization` header before forwarding, as the Claude API expects one credential for each request.